A print shop's ordering bot streams its replies and creates jobs through a tool. Occasionally its parser crashes on half-written tool arguments, and no backup model steps in although one is configured.

This is expected under server-side fallback, the Claude API beta with the header `server-side-fallback-2026-07-01`. Fallback models can call tools just as the requested model can. On a stream, however, a refusal that arrives while a tool-use block is still open is returned without a retry, whether the tool is a client tool, a server tool or an MCP tool. The input of that open block can be cut off, so the bot should check for `stop_reason` `refusal` before acting on it.

Two recovery routes exist. The refusal can still carry a token for the shop's own retry. A non-streaming request without a schema is also retried at this same point.